**Q: I've only got a couple of minutes before a call. What does the short setup of the commercial-legal plugin actually give me?**

The quick setup of Anthropic's commercial-legal plugin is described as taking 2 minutes. It captures four things about you: your role, practice setting, jurisdiction and playbook side, meaning whether you work the sales or the purchasing side of contracts.

It also supplies working defaults for playbook positions, escalation thresholds, the LoL (limitation of liability) cap, indemnity direction and house style. These are defaults rather than your team's real positions. You can upgrade to the whole interview at any time:

```
/commercial-legal:cold-start-interview --full
```